**Q: Does my identity provider's JWT go directly onto each Claude API request?**

No, the JWT gets exchanged first. In Workload Identity Federation, the SDK posts your workload's signed JWT to `POST /v1/oauth/token`. Anthropic validates it against the trust rules you configured in the Claude Console and then issues an Anthropic access token (`sk-ant-oat01-...`), which the SDK sends on every request.

That access token has three properties. It is short-lived, and the SDK reruns the exchange before it expires. It is bound to a service account, a named non-human identity in your Anthropic organization. It is also scoped to exactly one workspace.